This three-sentence instruction is meant for integrations that must keep thinking disabled on Claude Opus 5:

```text
When you use a tool, you may say a brief sentence first. If no tool can express what the user asked for, say so instead of guessing. Do not include internal or system XML tags in your response.
```

It mitigates both artifacts that can occasionally appear in that mode: tool calls written as plain text, and internal XML tags in the visible output. The first sentence permits speech before a tool call, the second offers an alternative to forcing a call when no tool fits, and the third is a general ban on internal tags.